**Q: How do I pick a resolution and frame rate for a virtual camera in the Zoom Meeting SDK for Windows?**

The SDK suggests them. Your virtual camera, an `IZoomSDKVideoSource` implementation, receives the `onPropertyChange` callback with a `VideoSourceCapability` holding `width`, `height` and `frame`, where `frame` is the frame rate. The Zoom plugin's "Send Raw Data" guide advises respecting these suggestions so that your frame rate matches the network. Its pattern copies the suggested values into the class's own target members:

```cpp
void onPropertyChange(IList<VideoSourceCapability>* caps, VideoSourceCapability suggest) override {
    target_width_ = suggest.width;
    target_height_ = suggest.height;
    target_fps_ = suggest.frame;
}
```